`BetaToolUseBlock.input(Class<T>)` belongs to the beta message types of the Anthropic Java SDK. A `BetaToolUseBlock` is one tool call in Claude's response, and `input` parses that call's JSON parameters into an instance of the class that defines the tool. The helper below checks `name()` first, throws for a tool that it doesn't know, and tests the parsed object for null. `GetWeather` is the tool class and `Weather` is its result class.

```java
private static Object callTool(BetaToolUseBlock toolUseBlock) {
    if (!"get_weather".equals(toolUseBlock.name())) {
        throw new IllegalArgumentException("Unknown tool: " + toolUseBlock.name());
    }

    GetWeather tool = toolUseBlock.input(GetWeather.class);
    return tool != null ? tool.execute() : new Weather("unknown");
}
```